Direction decides which cursor a Compliance API integration saves when it reads the Activity Feed at `GET https://api.anthropic.com/v1/compliance/activities`. A job that picks up newer activities on each run keeps paging until `has_more` is `false`, records the final page's `first_id`, and supplies it without modification in `before_id` next time. A backfill walks the opposite way, so it records `last_id` and supplies that value in `after_id`. Saving a cursor between runs in this manner is the pattern called cursor-driven incremental reads.